**Q: I'm new to all this and just got the NVIDIA OpenShell demo for Claude Managed Agents running. My own agent uses skills, and I'd like it to have memory too. Where does the demo set those up?**

It doesn't. The OpenShell quickstart in `anthropics/claude-quickstarts` covers neither skills nor memory stores, though it gives a direction for each. For skills, its advice is to bake the skill files into the sandbox image. For memory, it points to the sibling directory `../docker-memory/`, which sits beside `openshell` under `managed-agents/self-hosted-sandboxes`.

If baking in the files means editing the `Dockerfile`, restart `./start.sh` to rebuild the image and then create a new session.